A crossword publisher's clue-checking service sends the puzzle pack to print layout as soon as the session goes quiet. One pack went out with half of its clues unchecked.

Quiet didn't mean done. The checking was a dynamic workflow run in Claude Managed Agents (beta), in which threads share out work with many pieces. A running run keeps the session `running`, but an idle run doesn't. When every open run is idle, the session can report `idle` while those runs are still open and unfinished. This happens at the budget, where the `stop_reason` is `budget_reached`, or after an interrupt.

The service should release a pack only after each run has sent `workflow_run.status_ended`, and it should read the run's `result`, since a run can also end stopped or with an error. A paused run might not end by itself, so resume it or ask the agent to stop it.